Last week Ingrid put careful formatting rules into the `append` field of one Claude Agent SDK script. Today she wrote a second script for another service, and Claude knows nothing about those rules.

Nothing was saved, and that is by design. Both code-based methods, `systemPrompt` with `append` on the `claude_code` preset (the Claude Code CLI's system prompt) and a custom `systemPrompt` string, apply to the session only. They are managed in code and versioned together with that code, and reusing them elsewhere means duplicating the code.

For rules that should outlast a session, Ingrid needs one of the file-based methods. CLAUDE.md persists as a per-project file and is versioned with the project. Output styles are saved as files too, can be reused across projects, and have user or project scope, so they suit rules she wants in both services.